Two pieces exist for a brewery's taproom-menu assistant: a declaration that GitHub's tokens are trusted, and a machine account. The missing piece says which runs may act as that account, where, and with what access.

An `anthropic_federation_rule` in the Anthropic Terraform provider for the Claude API makes that link. It names the issuer, the target service account, a scope, and a workspace. This rule refers to issuer, account, and workspace resources defined elsewhere in the configuration:

```hcl
resource "anthropic_federation_rule" "deploy" {
  name      = "research-deploy"
  issuer_id = anthropic_federation_issuer.github.id
  match = {
    claims = {
      repository_id       = var.github_repository_id
      repository_owner_id = var.github_repository_owner_id
      ref                 = "refs/heads/main"
      event_name          = "push"
    }
  }
  oauth_scope = "workspace:developer"
  target = {
    service_account = { service_account_id = anthropic_service_account.ci.id }
  }
  workspace_id = anthropic_workspace.research.id
}

output "federation_rule_id" {
  value = anthropic_federation_rule.deploy.id
}
```

The GitHub Actions workflow authenticates with this rule, so the output exposes its ID. A matching run swaps its OIDC token for a short-lived access token that acts as the service account in the workspace.